Percentages, means with standard deviations, medians and ranges are ways a protocol might present categorical and continuous data descriptively. Its inferential tests call for a stated p-value and confidence intervals for statistical significance, which concerns Type I error, along with a choice between one-tailed and two-tailed testing. These suggestions, meant as a guide and applied as appropriate, come from 9.4.1 General Approach in FDA-Clinical-Protocol-Template.md, an asset of Anthropic's clinical-trial-protocol skill in anthropics/healthcare.